Teams running a Claude 4-series model can request schema-following JSON if the model ID is on a short list. It contains `claude-haiku-4-5-20251001`, `claude-sonnet-4-6`, `claude-opus-4-5-20251101`, `claude-opus-4-6`, `claude-opus-4-7` and `claude-opus-4-8`; the two 4.5 entries are listed under dated IDs. These six 4-series models support the Claude Platform feature called structured outputs.